`.claude/skills` at the root of a GitHub repository is a directory from which Claude Managed Agents loads skills, the filesystem-based resources that give an agent domain expertise. It takes effect when a session mounts that repository through the `github_repository` resource. At session start the platform scans the directory, and every skill it finds there becomes available to the agent. This is a second route alongside attaching skills in the agent's `skills` array.